**Telling the Claude API where the cacheable prefix ends**

To reuse the unchanging start of a prompt, such as a system prompt and tool definitions, a request to the Claude API has to indicate where that static part stops. The position can be marked by hand with `cache_control` on a block, or chosen by the API when `cache_control={"type": "ephemeral"}` is passed at the top level of the request. Anything volatile belongs below that position. In prompt caching, this marker placed after the static prefix is called a breakpoint.